An `mcp_toolset` entry in a Claude Managed Agents agent's `tools` list refers to an MCP server through its `mcp_server_name` field. For GitHub, the Python SDK call `client.beta.agents.create` declares the server in `mcp_servers` with type `"url"`, the name `"github"` and the address `https://api.githubcopilot.com/mcp/`. The toolset's `mcp_server_name` matches that `name`.

```python
agent = client.beta.agents.create(
    name="GitHub Agent",
    model="claude-opus-5-6",
    mcp_servers=[{
        "type": "url",
        "name": "github",
        "url": "https://api.githubcopilot.com/mcp/",
    }],
    tools=[
        {"type": "mcp_toolset", "mcp_server_name": "github"},
    ],
)
```

No credential appears in this declaration. The GitHub MCP OAuth credential is attached later, through `vault_ids` on the session.